A freelance developer building an agent for a newsroom is writing approval rules for a publishing server's tools. He wonders what choices he has, whether a single tool offers the same choices as the whole server, and what settings belong inside each choice.

For an MCP toolset in the `anthropic_beta_agent` resource of the Anthropic Terraform provider, `permission_policy` has three optional attributes: `always_allow`, `always_ask` and `auto`. The same three are available in `default_config`, which covers every tool from the MCP server, and in an item of `configs`, which overrides the default for one tool. None of the three has nested fields in the schema, so each is written as an empty object.

```terraform
tools = [{
  mcp_toolset = {
    mcp_server_name = "publishing"
    default_config  = { permission_policy = { auto = {} } }
    configs = [{
      name              = "publish_article"
      permission_policy = { always_ask = {} }
    }]
  }
}]
```